**Personal and shared connectors in Claude Tag, compared**

Claude Tag (beta), which adds Claude to a Slack channel, can draw on two kinds of connector following Anthropic's announcement of September 24, 2026. Shared connectors are the ones an admin attaches to the channel. Personal connectors belong to an individual's Claude account and serve the requests which that individual makes in the channel.

| Question | Personal connector | Shared connector |
|---|---|---|
| Whose access is it? | The owner's; nobody else can use it | The channel's, attached by an admin |
| Under which account does the work appear? | The user's account, in that tool's own log, as with direct-message work | The channel's service account |
| Does it run unattended? | No | Yes, scheduled routines and anything Claude starts on its own use these |

With a personal connector, the owner controls how the output is presented. That person decides what Claude reaches and what the channel sees, just as in a direct message, and can disconnect a connector at any time.

Shared connectors are Anthropic's recommendation for tools needed for unattended actions or for actions the entire channel relies on. In an #on-call channel, for instance, Claude can help with CI triage and response, identifying issues and helping remediate them even after work hours, provided that shared connectors reach the runbook, monitoring tools and deployment history.

A single request can use both kinds. In Anthropic's illustrative example, Claude reads merged pull requests through a channel's GitHub connector. It reads a planning doc that only the requester, Priya, can open through her Google Drive connector, separately from the channel's work, and then posts what shipped and what is left.